**What the Claude API bash tool is**

The bash tool lets Claude ask for shell commands during a conversation on the Claude API. It belongs to the category of client tools, meaning tools whose execution happens in the developer's application. Claude never executes a command itself. It answers with a `tool_use` block, a piece of the response that names the command it wants run. The application executes that command in a bash session that it owns, then hands the output back inside a `tool_result` block.

Persistence is what makes the tool useful for multistep work. The application keeps a single bash process running from one tool call to the next, so each command inherits what earlier ones left behind: the working directory, environment variables, and files that were created. If Claude requests a change of directory in one call and a test run in the next, the tests run in the new directory.

The API plays no part in holding that state. It is stateless, and no detail of the shell session is carried between requests. The application therefore chooses the moment the session begins, its lifetime, and the point at which it gets restarted.

Four kinds of work suit the tool:

- **Development workflows**, such as running builds, tests and development tools.
- **System automation**, such as running scripts, managing files and automating tasks.
- **Data processing**, such as processing files, running analysis scripts and managing datasets.
- **Environment setup**, such as installing packages and configuring environments.